Short-lived reminders create a dilemma in tool loops on the Claude API. The application wants the text visible for just one turn, yet stripping it from the next request edits the history and makes the prompt cache miss from that spot onward. A message that expires by itself removes the need to strip anything. That message is a `role: "system"` entry in `messages` with `clear_at: "next_user_message"`, offered under the beta `mid-conversation-system-clear-at-2026-08-21` on the models and platforms that accept mid-conversation system messages, which excludes Claude Sonnet 5.